**"Catch issues before formal review" with Claude Code**

"Catch issues before formal review" is a Claude Code prompt library entry showing that Claude Code can pre-review documents that are not code. The prompt names the document, the kinds of problems to look for, and the review that comes next:

```text
review launch-post.md for unsupported claims, missing attributions, and brand-guideline issues and list anything I should fix before it goes to legal
```

The requested result is a list of fixes to make ahead of the formal review. Use your own file name when adapting it.